**Does the asterisk at the end of a `subject_prefix` matter, or is it just style?**

It changes the match. In a Claude API Workload Identity Federation rule, `subject_prefix` is compared with the subject of the workload's identity token. Leave off the trailing `*` and the value has to equal the whole subject, despite the field's name.

The field suits issuers that always write the subject in one format. When you use it, make the value name your organization or project, along with the branch or environment. GitHub Actions writes its subject in more than one format, so a rule for it is better built on `claims` such as `repository_id` than on the subject.